**Can I target a mounted repo by its URL when changing its GitHub token on a Claude Managed Agents session?**

The update call identifies the repository by its resource ID, so the change takes two PHP calls in the Managed Agents beta. List the session's resources to get the ID, then update that resource with the new token. `$listed->data[0]->id` is right only when the repository is the first entry. If the session has other resources, check each entry's `type`, and note that `memory_store` entries have no ID.

```php
$listed = $client->beta->sessions->resources->list($session->id);
$repoResourceId = $listed->data[0]->id;

$client->beta->sessions->resources->update(
    $repoResourceId,
    sessionID: $session->id,
    authorizationToken: 'ghp_your_new_github_token',
);
```